"We never asked it to reason, so why is it reasoning?" asks a developer at a climbing gym, whose class-description writer has just moved from Opus 4.8 to Claude Sonnet 5.6. The Python request has no `thinking` parameter and never had one.

What an absent `thinking` parameter means in the Claude API depends on the model. On Opus 4.8 and Opus 4.7, leaving it out means no thinking. On Claude Opus 5, Claude Opus 5.5, Claude Opus 5.6 and Claude Sonnet 5.6, leaving it out runs adaptive thinking, exactly as if the request had sent `thinking={"type": "adaptive"}`.

The gym's unchanged code therefore produced no thinking on Opus 4.8 and produces it on Claude Sonnet 5.6, where thinking is always on. Depth there is controlled with `output_config.effort`, for example `output_config={"effort": "low"}`.